**Which test answers which question? A guide to checking readiness**

Several exercises in Anthropic's "Preparing your security program for AI-accelerated offense" test different parts of a defense. Choose by the question that needs answering.

**If the question is what an attacker can reach from outside,** run autonomous external red-teaming. Aim an AI offensive agent at your own perimeter, give it no credentials and no source access, and let it determine what is reachable, fingerprint it, and attempt to chain the results into a foothold.

**If source scanning is already in place,** the external test is still worth considering. Anthropic says it can catch things that source scanning doesn't see, among them default credentials, misconfigured storage, forgotten hosts and exposed management interfaces. Schedule it whenever you refresh your inventory of internet-facing systems.

**If the question is which attacks you would notice,** map detection coverage against MITRE ATT&CK, the standard vocabulary of attacker techniques that most detection tools already use. Give priority to lateral movement and credential access. The post holds that knowing what you can and can't detect is more useful than a general aim to "improve detection."

**If only an afternoon is available,** use Atomic Red Team, an open-source library of small, safe tests mapped to ATT&CK techniques. Run a handful, see which ones your logging caught, and you have a concrete coverage map.

**If the question is whether the response holds under load,** run a tabletop exercise with five incidents in the same week. The usual scenario has one critical Common Vulnerability and Exposure (CVE) with a working exploit landing on a Monday, and Anthropic says relying on it might be unwise given improved AI capabilities.